Section 10.1.8 of the NIH/FDA clinical trial protocol template, bundled with the clinical-trial-protocol skill in Anthropic's healthcare repository, lists training among the topics for a site's quality management standard operating procedures (SOPs). The SOPs should describe staff training methods and how such training will be tracked. If applicable, they should also describe calibration exercises conducted prior to and during the study to train examiners and to maintain acceptable intra- and inter-examiner agreement.